An operations manager at a software reseller is deciding whether his marketing team may link their email platform to an AI assistant. His worry is practical: could a badly worded request fire off a mailing, delete contacts or alter the subscription plan?

For the Campaign Monitor connector for Claude, the limits are stated plainly. It can't send or schedule campaigns. It can't change subscribers or billing. It can't export subscriber data. Its view is also bounded by the person using it, since it only sees what that user can already see in Campaign Monitor. What it does do is report on campaigns, audit drafts, build segments that are saved once the user approves, and save new emails as drafts, which the team reviews and sends in Campaign Monitor itself.